While debugging a Claude API integration in .NET, you may want to see which status code came back or what a response header contained. The regular methods of the Anthropic C# SDK deserialize the response into a C# class, so the call has to be written differently to reach the status, headers or raw body. A message request on an `AnthropicClient` becomes:

```csharp
var response = await client.WithRawResponse.Messages.Create(parameters);
var statusCode = response.StatusCode;
```

The added piece, valid for any HTTP method call on a client or a service, is `WithRawResponse`.